Reversia reported 99% translation accuracy with Claude in Anthropic's case study, written when Claude Sonnet 4.6 was the platform's primary translation model. To validate its output, the Shopify translation company has independent native-speaking translation professionals audit batches of merchant content across multiple language pairs. Accuracy consistently landed at 99% across those audits.